Six or eight test devices cover only part of the hundreds of device and browser combinations in users' hands, so some edge cases escape even careful checking. Repeating that check for each layout change also slows the development cycle. Device testing does still expose many rendering problems that occur in the real world. This assessment of physical device testing appears in "Build responsive web layouts", the article Anthropic released on October 10, 2025.